The `/ralph-loop` command in the Ralph Loop plugin for Claude Code accepts a task prompt followed by two optional flags. Its argument hint reads:

```yaml
argument-hint: "PROMPT [--max-iterations N] [--completion-promise TEXT]"
```

`PROMPT` is the task that Claude works on. `--max-iterations N` sets a maximum number of iterations, and `--completion-promise TEXT` supplies the completion promise, a statement Claude may output only once it is true. The square brackets mark both flags as optional.